How does an app get Claude Fable 5.2 to call a lookup tool when forcing the call returns a 400 error? It says in the instruction which tool to use and leaves `tool_choice` on `auto`. When all the app ever wanted was JSON that fits a schema, it can switch to JSON outputs instead. Organizations with customer-managed encryption keys get neither schema feature on this model, so they rely on the instruction plus `auto` and check the tool input themselves. For everyone else, the setting that makes the call match its schema is `strict: true`, known as strict tool use.